A freelance infrastructure consultant knows which identity issuer his client trusts but was never given the identifier of the rule that accepts its tokens. He needs to look the rule up from Terraform anyway.

The `anthropic_federation_rule` data source in the Anthropic Terraform provider (public beta) reads a federation rule, an authorization rule binding an external OIDC identity to Anthropic. It has two optional arguments. `federation_rule_id` takes the rule's ID directly. `find_one_by` offers filters: `issuer_id` narrows the lookup to rules referencing that federation issuer, and `include_archived` is a boolean that includes archived resources and defaults to false.

```hcl
data "anthropic_federation_rule" "by_issuer" {
  find_one_by = {
    issuer_id        = var.issuer_id
    include_archived = true
  }
}
```

He sets `include_archived` to true only because he suspects the rule may have been archived; left out, archived rules are excluded.